**Field notes: sizing Claude API spend for a solo developer with no analytics access**

A freelance developer runs a recipe chatbot on an individual account. Individual accounts have no credential for the Usage and Cost Analytics API, and he declined to pay for a baseline run. The baseline therefore had to be estimated from the code and labeled as an estimate.

*Tokens.* The system prompt and sample files went through `count_tokens`, which reports how many tokens a prompt or file contains and performs no inference.

*Rates.* Anthropic's live Pricing page is the preferred origin for rates, but the fetch failed that day. Realized rates from the analytics reports would have been next, and this account has no such reports. The third option worked: the developer supplied current rates himself. Had he been unable to and still wanted a number, a recalled rate could have appeared with the label "unverified - from memory" at each use. That rule applies to all models.

*Expected savings.* The Cost Optimization page was also unreachable, so the candidate levers were ranked in relative buckets with no percentages or other figures.

*Sanity check.* The first estimate multiplied the cost of one exchange by the number of exchanges, and it fell short of the monthly bill he read off the Console. A mismatch between an estimated baseline and a known bill usually traces to conversation history that grows across turns, which a single-turn calculation misses. His users often ask several follow-up questions per recipe, so the estimate was redone by counting the prompts of later turns as well, with their accumulated history included.